**Q: I need to push a huge number of items through Claude and get them back as fast as possible. I thought Haiku was only meant for chatbots, so should I use something else?**

Claude Haiku is the right choice for that job too. Choose Haiku whenever speed matters most, and that covers two kinds of work: real-time user interactions, and high-volume processing where you need the fastest possible responses. Haiku is Claude's fastest model family and is optimized for speed and cost efficiency rather than maximum intelligence. If the items turn out to be complex tasks that require strong reasoning, Claude Opus suits them better, though it trades away speed and cost for quality.